From a shell, an administrator of a Claude Enterprise organization can put the User `user_01WxYzAbCdEfGhJkMnPqRsTu` into an RBAC Group with one command, once `RBAC_GROUP_ID` and `ANTHROPIC_API_KEY` are set:

```bash
curl https://api.anthropic.com/v1/organizations/rbac_groups/$RBAC_GROUP_ID/members \
    -H 'Content-Type: application/json' \
    -H 'anthropic-version: 2026-10-21' \
    -H "Authorization: Bearer $ANTHROPIC_API_KEY" \
    -d '{
          "user_id": "user_01WxYzAbCdEfGhJkMnPqRsTu"
        }'
```

This curl command calls the Claude API endpoint named Add RBAC Group Member. Other organizations lack the RBAC Groups API, and a group with source type `"scim"`, provisioned by an identity provider, cannot have its membership changed this way.